Time to first visible output, as a Claude API measure, stops its clock at the first thing a person or the application can use: either the first text or the start of a tool call. Thinking does not count. If a response thinks first, this point arrives only after the thinking is done, and that holds whatever the display setting is. As a result it can trail time to first token, which counts thinking tokens, by many seconds.